**I archived a memory store yesterday and now it's gone from my list call. I thought listing returned everything. Did archiving wipe it?**

Its absence from the list is the expected default. The beta List Memory Stores endpoint in the Claude API, `GET /v1/memory_stores`, leaves archived stores out unless you ask for them. The switch is the optional boolean query parameter `include_archived`, whose default is `false`. Set it to `true` and archived stores are included in the results:

```bash
curl "https://api.anthropic.com/v1/memory_stores?include_archived=true" \
    -H 'anthropic-version: 2026-10-21' \
    -H 'anthropic-beta: agent-memory-2026-07-22' \
    -H "Authorization: Bearer $ANTHROPIC_API_KEY"
```

A plain request with no parameters therefore shows only the stores that are not archived.